Two colleagues at an e-learning company quote different multipliers for what their Claude Sonnet 5.5 coding assistant would save by not paying full input price for repeated context. One says 3.1, the other 2.8. Both numbers describe prompt caching, at different prices.

Anthropic re-priced recorded token counts from Claude Sonnet 5.5 runs on its 478-problem SWE-bench Pro subset. With cache reads (reused prompt content) at $0.10 USD per million tokens, running without caching would cost 3.1 times as much at `high` effort, the default, and 2.4 times as much at `medium`. At the launch cache-read price of $0.20 USD, the figure at `high` is 2.8 times. A task's first request is priced as a cache write in each case.

The team should turn caching on and use the multiplier that matches its effort level and the $0.10 rate. Those rates apply to Sonnet 5.5 only.